**I raised someone's Claude Enterprise spend limit for a crunch project. If I delete that override afterward, they drop to zero, don't they?**

Deleting the override doesn't set them to zero. In the Spend Limits API, `POST /v1/organizations/spend_limits` creates a per-user override, which pins the member to a specific limit regardless of what they would otherwise inherit. Removing it with `DELETE /v1/organizations/spend_limits/{spend_limit_id}` returns them to their inherited limit, which comes from their group, their seat tier or the organization default. The case to watch is the opposite of your worry: if no inherited limit exists, the delete leaves the member unlimited. Both calls need an Enterprise Admin API key with the `write:spend_limits` scope.